An Owner at a game studio, Tomasz, saved a bad edit to the Claude Code policy for his engine programmers on Friday. He has started retyping the old JSON from memory.

He doesn't need to. On an Enterprise plan, each group configuration in Claude Code server-managed settings has a version menu, and so does the catch-all for members with no group configuration. Tomasz opens the configuration under **Organization settings > Claude Code > Managed settings** on claude.ai, selects the **Advanced** tab, chooses the good version beside `settings.json` and clicks **Restore this version**. That button saves the chosen version's settings as the newest version.

The programmers won't all see the fix instantly. Members who receive that configuration get the restored settings within about an hour. Keys that apply only at the next launch are the exception, and they wait until Claude Code is started again.